**Relayed messages: label them and don't send them alone**

A relayed message is outside text that an application passes to Claude in a `user` message. With async tools on the Claude Messages API, Claude sometimes takes such text for the result of a call that's still running. When relaying, the application's code should say where the text came from, and the text shouldn't be sent as a `user` message on its own.